Within the Amazon Bedrock user guide, the Bedrock pricing guide serves as AWS's documentation on how the service is priced. Readers can open it at https://docs.aws.amazon.com/bedrock/latest/userguide/bedrock-pricing.html. It is one of the pricing resources for developers who use Claude models on Bedrock's `bedrock-runtime` endpoint through the `InvokeModel` or `Converse` API, alongside the separate Amazon Bedrock pricing page that AWS hosts at https://aws.amazon.com/bedrock/pricing/.